The final `message_delta` event of a streaming Claude API response carries the report on context editing, the beta feature (header `context-management-2025-06-27`) that clears older tool results and thinking blocks on the server. Next to `delta` and `usage`, the event holds a `context_management` object whose `applied_edits` array lists the edits applied to the request. The event has this shape, with the array's entries omitted:

```json
{
  "type": "message_delta",
  "delta": {
    "stop_reason": "end_turn",
    "stop_sequence": null
  },
  "usage": {
    "output_tokens": 1024
  },
  "context_management": {
    "applied_edits": [
      // ...
    ]
  }
}
```